**Claude Models on Google Cloud (Google managed): What It Is and What It Needs**

Claude is available on Google Cloud through two offerings. One of them, Claude Models on Google Cloud (Google managed), is run by Google itself as a component of Google Cloud's Agent Platform. A developer reaches Claude there in one of two ways: through the Anthropic SDK or with cURL. Anthropic's `ant` command-line tool is not an option, because it does not support this offering.

The prerequisites sit on the Google Cloud side. The first is a Google Cloud project that is able to use Agent Platform. The second applies to local development, where the gcloud CLI, Google Cloud's command-line tool, has to be installed.

Permissions come next. Whichever identity sends the requests must hold an IAM role containing the permission `aiplatform.endpoints.predict`. The Agent Platform User role, whose ID is `roles/aiplatform.user`, includes that permission. It is one example, and the requirement itself is the permission, so a different role that carries `aiplatform.endpoints.predict` meets it too.

One model adds a condition at the project level. Before Claude Opus 5.6 can be called on the Google managed offering, the project needs one of two things: data sharing turned on, or zero data retention approved for that model. A project with neither gets a 403 error back from its Claude Opus 5.6 requests.